Two founders share a codebase for a restaurant booking app, written largely with an AI agent. One complains that new features often do not work. The other worries that the overall structure of the code gets messier each month.

These are two of the four core failure modes that the Matt Pocock's Skills plugin, listed in the Claude marketplace, says it addresses. The listing calls them non-functional code and architectural decay, and it gives each its own remedy.

Against non-functional code, the plugin offers TDD (test-driven development) and structured debugging loops. The first founder would reach for `/tdd`, which follows red-green-refactor loops.

Against architectural decay, it offers specs, architecture review and codebase design skills. The second founder could use `/to-spec` to turn a conversation into a formal spec and `/improve-codebase-architecture` for architecture optimization.